**List Memories with curl on the Claude API**

List Memories, a beta endpoint that lists the text documents in a memory store, is called on the Claude API at `api.anthropic.com` as shown below. The store's ID comes from `$MEMORY_STORE_ID`. Three headers go with the request: the API version `2026-10-21`, the beta name `agent-memory-2026-07-22`, and the API key as a bearer token.

```bash
curl https://api.anthropic.com/v1/memory_stores/$MEMORY_STORE_ID/memories \
    -H 'anthropic-version: 2026-10-21' \
    -H 'anthropic-beta: agent-memory-2026-07-22' \
    -H "Authorization: Bearer $ANTHROPIC_API_KEY"
```